**What to install before the sandbox chart**

Amara administers an EKS cluster for a travel booking site. She is about to install the Helm chart `cma-sandboxes` for self-hosted Claude Managed Agents sandboxes when she notices that nothing on the cluster would manage the session pods yet.

That role belongs to the Agent Sandbox controller. On every cluster except GKE, which has it as an add-on, it is installed once, before the chart, with a script:

```sh
sh sandboxes/kubernetes/install-agent-sandbox.sh --context CONTEXT
```

Two conditions apply. The script is run as a cluster administrator, and it is run from a checkout of the anthropics/anthropic-cli repository at the tag of the sandboxes release being installed, `sandboxes-v<version>`. Amara checks out the tag that matches her chart release, replaces `CONTEXT` with the context of her cluster, runs the script, and only then installs the chart.